Organization settings in Claude Enterprise is where groups (named sets of members) and their role assignments live. A role is the set of permissions attached to a group, and that assignment is managed on the Claude side. Group membership has a different origin: it syncs from the organization's identity provider over SCIM. An organization that doesn't sync creates its groups by hand in Organization settings.